`platform.claude.com/sessions` is the address of the Sessions page in the Claude Console. The page lists every Claude Managed Agents (beta) session in the workspace and gives six details for each: status, agent, token usage, cost, creator, and creation time. Select any session in the list and it opens in the session viewer, the no-code view of what the agent did, which only Developers and Admins can access.